**The `group` object in token usage rows**

Get Token Usage By Dimension (`GET /v1/organizations/analytics/usage`, in beta on the Claude API) breaks usage out by dimension. A dimension is an attribute of usage, such as the model or the workspace, requested through the `group_by[]` query parameter. In each row of the response, `group` states which dimension values the row describes. It sits beside three other fields: `usage`, with the token metrics, and `starting_at` and `ending_at`, with the period covered.

The object has 22 fields, which can be read in families:

- **Identity:** `actor`, `actor_type`, `api_key_id`, `user_profile_id`, `rbac_group_id`
- **Organization and place:** `organization_id`, `workspace_id`, `claude_project_id`, `slack_channel_id`
- **Agent and deployment IDs:** `agent_id`, `session_id`, `deployment_id`, `environment_id`
- **How usage was served:** `model`, `product`, `context_window`, `inference_geo`, `service_tier`, `speed`
- **Tag fields:** `claude_tag_category`, `claude_tag_user_id`, `tags`

Fields such as `service_tier`, `session_id`, `speed` and `workspace_id` are populated only when they are in `group_by[]`.

`actor`, the identity that usage is attributed to, is a nested object. For a user, it looks like this:

```json
"actor": {
  "deleted": false,
  "email_address": "user@example.com",
  "name": "Jane Doe",
  "type": "user_actor",
  "user_id": "user_01WxYzAbCdEfGhJkMnPqRsTu"
}
```

The `type` value `user_actor` marks the identity as a user. `user_id` is a tagged `user_...` ID, `name` and `email_address` describe the person, and `deleted` is a boolean. Sending `group_by[]=actor` breaks usage out per identity.